**Recovered upload exists, yet its skills are missing in claude.ai**

*I confirmed my failed Plugins API upload was stored. I never saw a `registration_pending` error, but members can't use the skills.*

Follow the `registration_pending` procedure anyway. Registration is the step that makes a version's skills usable by members in claude.ai. An upload that failed in another way can also leave it incomplete, and no field shows whether it finished.

First rule out the version's content scan and the plugin's installation settings. If the plugin is not pinned to a chosen served version, upload the same files again. That reruns registration and stores one more identical version, normally served at once, so members can lose the plugin to content scanning. If it is pinned, upload a new version and set `served_version_id` to it.